**Relocating temp files or switching off background tasks in Claude Code**

Some environments have their own requirements about where temporary files go. For those, Claude Code 2.1.5 provided a way to override the directory that holds its internal temp files: the `CLAUDE_CODE_TMPDIR` environment variable. A different need is turning background task functionality off entirely, covering both auto-backgrounding and the Ctrl+B shortcut. Claude Code 2.1.4 handled that with another environment variable, named `CLAUDE_CODE_DISABLE_BACKGROUND_TASKS`.